**I saw that Anthropic interviewed two people from Tribe AI. Pooja Brown is the CEO, right?**

No, Pooja Brown is Tribe AI's CTO. The CEO is Jaclyn Rice Nelson, who is also a co-founder of the company. Both of them were interviewed for Anthropic's customer case study, which is titled "A conversation with Jaclyn Rice Nelson and Pooja Brown about scaling Tribe AI on Claude." Anthropic's introduction says the conversation was about being both an Anthropic partner and a Claude customer, managing risk for regulated customers, and what enterprise leaders can take from Tribe's experience.